Twelve interns at a design agency are about to experiment with the Claude API, and the studio director, Marguerite, wants their monthly costs capped well below what the whole agency may spend.

A Workspace spend limit in the Claude Console does this. A Workspace is a space that separates API resources by use case, and the interns have their own. On the Workspaces page at platform.claude.com/settings/workspaces, Marguerite selects that Workspace, clicks "Spend limits" in the panel that opens, and chooses "Change limit" under Monthly limit to enter an amount.

Three conditions apply. The amount can only be lower than the organization's limit. If she leaves it unset, the Workspace defaults to the organization's limit. A spend limit cannot be set for the default Workspace, so the interns' work has to be in a different one for this cap to be possible.